**Q: Vertex endpoints in the Anthropic TypeScript SDK: did global and US multi-region arrive together? What about auth options?**

They arrived about eight months apart. The Anthropic TypeScript SDK added support for the Vertex global endpoint in version 0.58.0 on 2025-08-05, and support for the Vertex US multi-region endpoint in version 0.83.0 on 2026-04-03.

The authentication change came before either of them. Version 0.56.0, released on 2025-07-03, added support for the AuthClient interface on Vertex to make authentication more flexible. In order, that is AuthClient in 0.56.0, the global endpoint in 0.58.0 and the US multi-region endpoint in 0.83.0, so releases from 0.58.0 through 0.82.0 predate only the last of the three.